**External Researcher Access Program: which models are excluded**

Anthropic's External Researcher Access Program provides free API credits for the standard model suite, and it gives no access to non-standard, nonpublic or experimental models. Anthropic's reason is the need to keep a free, high-volume program sustainable. Access to such models is reserved for a very limited number of pre-deployment testing partnerships, which are not part of the program. Anthropic continually evaluates its offerings and may consider expanding access to additional models in the future.